Why would a Terraform run leave a failed create unretried when a server error might have cleared on a second attempt? A server error or dropped connection doesn't prove that nothing was created, and repeating the call risks two objects where one was wanted. Avoiding such duplicates is the reason that the Anthropic Terraform provider holds back from retrying most creates after either failure. The object may exist while missing from Terraform state, so look for it and import it before the next apply.